**Q: My laptop runs 64-bit Windows with plenty of RAM, but my Office install is 32-bit. That shouldn't matter for big workbooks in Claude for M365, right?**

It does matter. On 64-bit Windows, 32-bit Excel can use only up to 4 GB of memory, so a 64-bit operating system does not remove the limit. Claude for M365 does its work inside Excel, and very large ranges or heavy formulas can make the app slow down or stop responding. Use 64-bit Office for large workbooks. Closing the files you are not working in also helps, because workbooks opened in the same instance of Excel share one Excel process.